**What does Cainex do with agents, and why is it so careful?**

Cainex reads medical records and generates the codes that direct hospital billing, and it does so by combining agents with deterministic checks. Anthropic's "The Claude Code guide for startups" (August 20, 2026) calls it a particularly illustrative example of that combination. The caution comes from the stakes, as co-founder and CTO Uriah Israel explained: "In medical coding, a wrong code isn't a typo. It's a billing and compliance event. That one fact governs how we build." The guide presents Cainex under its third rule, "Trust, but verify," which says automation depends on reliably monitoring and verifying outcomes.